`error.details.error_code` is the field of the response body in which the Claude API's token counting endpoint, `POST /v1/messages/count_tokens`, reports its specific error codes. Values such as `tool_name_conflict` (HTTP status 400) and `enforced_spend_limit_reached` (HTTP status 429) appear there. These codes are not the only possible failures: like any Claude API method, the endpoint can also return the general HTTP errors.